**Before I add the EasyGerber plugin: my understanding is that Claude can change and export boards with it, not only view them. Correct?**

That matches how the plugin's Claude marketplace listing describes it. The component named easygerber is said to let Claude create, inspect, revise, export, or explicitly delete EasyGerber circuit boards. It can also submit EasyGerber feedback when the user has requested it. According to the listing, these actions are carried out using EasyGerber's remote MCP tools. Two qualifiers in the description are worth keeping: deletion is worded as "explicitly delete", and feedback is worded as "user-requested". Among the uses listed for the component are EasyGerber board work and bug reports.